**`BetaMessageParam` and the example's call settings**

`BetaMessageParam`, imported from `anthropic.types.beta`, is the element type of the history list in Anthropic's Python example of keep-tail compaction (Claude API beta, header `compact-2026-09-04`), which summarizes older turns and keeps recent ones.

```python
from anthropic.types.beta import BetaMessageParam

history: list[BetaMessageParam] = []
```

Replies are stored whole through `history.append({"role": "assistant", "content": response.content})`. Ordinary calls and the compaction call both use `model="claude-opus-5-6"` and the same `system` prompt. Their output limits differ: `max_tokens=8192` for ordinary turns and `max_tokens=16000` for compaction.